**Jobs that run for a long time**

*I'm fairly new here. My agent does big multi-step jobs, and I haven't chosen a Claude model yet. Which models have prompting advice about long work?*

Long-running work shows up in several of Anthropic's model-specific prompting guides, under three different labels:

| Topic | Guides that list it |
| --- | --- |
| Finishing long tasks | Claude Fable 5.2 (also Claude Mythos 5.2), Claude Fable 5.1 (also Claude Mythos 5.1) |
| Research and long agent tasks | Claude Sonnet 5.6, Claude Opus 5.6 |
| Early stopping in long agent prompts | Claude Haiku 5.5 |

Each guide describes where that model behaves differently and what to change in your prompt. Once you settle on a model, read its guide first and the general prompting techniques after it.